# Nicole Hedley of Headstart: Annotated Quotations

Nicole Hedley, an experienced engineer, founded Headstart in December 2022 after seeing that traditional development incentives and timelines did not align with new AI capabilities. The company helps other companies implement AI effectively to speed up development. These remarks appear in Anthropic's customer case study on Headstart, which identifies her as co-founder.

**"Claude does 90 to 97% of the code implementation so I can focus my time on architecture design & problem solving."**
This is her account of how work is split at Headstart. Claude produces nearly all of the client code, and design and problem solving stay with her.

**"I built an entire iPhone app for a client on Friday just using screenshots. It's absolutely mind blowing to me."**
Hedley was describing rapid application development with Claude, in which whole applications take a fraction of the traditional time.

**"If the AI is truly coding, it doesn't need a coding editor, so what does that look like?"**
Here she turns to the future. In her picture, AI handles the implementation details while people have conversations, solve problems and whiteboard, and traditional coding environments might disappear.

**"My hypothesis is software engineers will be way more expensive, and the expertise will be more important with what good looks like, and how to plug the pieces together."**
She offers this as a hypothesis. It predicts a much higher cost for engineers and greater weight on judging quality and fitting components together.